**Q: Security review tomorrow. May I describe the `AgentToolContext` directory settings on our Claude Managed Agents worker as "filesystem isolation"?**

That wording would overstate what they do. `AgentToolContext` is the execution context for tool calls on a self-hosted worker in Claude Managed Agents (beta on the Claude API and Claude Platform on AWS). Its two directory options, `allowed_roots` and `read_only_roots` (TypeScript: `allowedRoots`, `readOnlyRoots`; Go: `AllowedRoots`, `ReadOnlyRoots`), govern the file tools and nothing else. The first adds directories that `read`, `write`, `edit`, `glob` and `grep` can reach. The second names directories under which `write` and `edit` refuse paths.

The `bash` tool is outside this policy, so a shell command that the agent runs is not limited by either list. An accurate description for your review is "a guardrail for the file tools, not a sandbox, with `bash` unconstrained by it."